**Acting before, after or on failure of a tool call**

Three moments in a single tool call can trigger a callback in the Python and TypeScript versions of the Claude Agent SDK. To refuse or alter a call while it is still a request, such as a dangerous shell command, register the callback as a hook on `PreToolUse`. Recording a successful call, for example writing a file change to an audit trail, belongs on `PostToolUse`. When the tool's execution fails and the error needs handling or logging, the matching event is `PostToolUseFailure`.